Every few nights, Oleg's CI job that runs Claude Code dies at 3 a.m. because the API was at capacity. Nobody is awake to restart it, so the DevOps engineer wrote a loop that reruns the whole job from scratch.

Claude Code has a retry watchdog for unattended sessions such as CI jobs. It is unset by default and is turned on with an environment variable:

```bash
export CLAUDE_CODE_RETRY_WATCHDOG=1
```

With it set, Claude Code keeps retrying `429` and `529` capacity errors beyond the count in `CLAUDE_CODE_MAX_RETRIES`, whose default is 10.

The watchdog has exceptions. Outside fast mode, it stops on responses such as a `429` for a usage-credit spend limit or a scheduled gateway spend cap, certain out-of-credits `429` responses (both v2.1.239 or later), and a `429` or `529` carrying `x-should-retry: false` (v2.1.311 or later) unless the API couldn't check usage credits.